# Questions about what users see in a lazy-authentication Claude connector

Lazy authentication lets an MCP server offer public tools in Claude without sign-in and request OAuth only for protected tools. What appears in the conversation depends on the server's responses.

**What makes the Connect card appear?**
A transport-level HTTP `401` with a `WWW-Authenticate` header. Claude pauses the tool call, runs the OAuth flow, and retries the call afterward. If the user's organization has Enterprise Managed Auth configured for the connector, the same refusal produces a silent token exchange and the user sees no prompt.

**Testers report a chat message telling them to sign in, with no button. Why?**
The server returned a `200` that wraps a tool error where a `401` was needed. Sign-in wording in the chat without a **Connect** button is the sign of that mistake.

**Can a `403` prompt the user?**
Only one form can. A `403` accompanied by `WWW-Authenticate: Bearer error="insufficient_scope"` triggers re-authentication for scope step-up, which obtains scopes that a signed-in user's token lacks:

```http
HTTP/1.1 403 Forbidden
WWW-Authenticate: Bearer error="insufficient_scope", scope="orders:write"
```

Every other `403` reaches the user as a terminal error.

**Which app name should the consent screen show?**
When the authorization server identifies Claude through a Client ID Metadata Document, Claude's `client_id` is an HTTPS URL that serves its registration details. Show the host of that URL as the app requesting access. The document's `client_name` is the wrong choice, because the document is self-asserted.